**Code Review for Claude Code: comment commands**

Code Review for Claude Code (Team and Enterprise plans, not available with zero data retention) responds to three comments on a GitHub pull request (PR):

- `@claude review` starts a single review without opting the PR into push-triggered reviews. It works regardless of the repository's configured trigger.
- `@claude review always` starts a review and opts that PR into push-triggered reviews going forward.
- `@claude review stop` turns those push-triggered reviews off.